The `webhook-id` header on an Inference hooks request holds the same value as the `request_id` field in the request body. Inference hooks, available only to Claude Enterprise organizations, have Anthropic send a signed `POST` to your AI security server, which answers with an allow or deny verdict. Because header and body field are equal, both identify the same delivery, and the value is unique for each one.